**Q: How do I say where a click should land in the beta Messages API browser tools, and where are pixel positions measured from?**

The type for this is `BetaBrowserClickTarget`, and it takes one of two forms. One is a `BetaBrowserCoordinateTarget`, which has `type: "coordinate"`, an `x` counted in pixels from the left edge of the viewport and a `y` counted from the top edge. Both numbers have a minimum of 0 and use the same frame as a full-viewport screenshot. The other form is a `BetaBrowserRefTarget`, an element reference returned by a prior `read_page` or `find` result. The coordinate form:

```json
{ "type": "coordinate", "x": 240, "y": 120 }
```

The reference form:

```json
{ "type": "ref", "ref": "ref_7" }
```